Two property listing companies have just merged. One reaches Claude through AWS and the other through Google Cloud, and both want an agent that farms out thousands of listing descriptions to helper agents for rewriting. The lead developer asks whether either team has to move first.

Dynamic workflows handle this job: an agent writes a program that runs many agents and combines their results, and the server runs it in the background. The feature is offered through the Managed Agents API on three platforms:

- the Claude API
- Claude Platform on AWS
- Claude Models on Google Cloud (Anthropic managed)

On each of the three it is in beta and covers all models. A team on Claude Platform on AWS and a team on Claude Models on Google Cloud (Anthropic managed) can therefore both use it. Each enables `workflows` in the agent's `multiagent` block and includes the beta header `managed-agents-2026-04-01`.